**Q: How do I run the policy monitor in the privacy-legal plugin, and how do I pick the mode?**

The command is `/privacy-legal:policy-monitor`, from Anthropic's anthropics/claude-for-legal repository, and the argument decides the mode. Run it with no argument, or with `--sweep`, and you get sweep mode, also called crawl mode, which looks through saved outputs for places where the privacy policy has drifted from practice. Pass a description of a proposed new practice and you get direct query mode, which checks that practice against the policy.

```
/privacy-legal:policy-monitor
/privacy-legal:policy-monitor "We want to start using behavioral data to personalize onboarding emails"
```

The first line starts a sweep, and the second asks a direct question about one planned practice.